`claude_code.tool.blocked_on_user` and `claude_code.tool.execution` are child spans of `claude_code.tool` in Claude Code's OpenTelemetry traces (beta). On Claude Code v2.1.346 or later, they repeat identifying attributes from the parent. The `blocked_on_user` span carries `tool_name`, `tool_name_safe`, `tool_use_id` and `gen_ai.tool.call.id`. The `execution` span carries `tool_name` and `tool_name_safe`. In each case the values are the same as on the parent span.